# Troubleshooting first-time PR Steward setup

PR Steward is the Claude feature that pushes commits to GitHub pull requests. It is configured at **Organization settings > Claude Ship**.

## Nothing happened after commenting `@claude steward`

A successful test adds the `claude-pr-steward-watching` label to the pull request. If the label is missing, compare your test with the setup conditions:

* **Access.** The pull request should come from an account that has write access.
* **Author coverage.** **Runs for**, under the **Steward** switch, must cover that account. With **All eligible authors** there is no list to fill in. With **Listed users only**, the author's GitHub username has to be entered.
* **Which username.** For repositories on a GitHub Enterprise Server instance, the entry is the person's username on that instance. Someone who also opens pull requests in your github.com repositories needs both usernames entered.
* **Repository setting.** Turning PR Steward on for the organization is only the first level. Click **Edit** beside the repository and confirm that **Steward** is **Manual (@claude steward)**. The initial setup also includes clicking **Change** beside **Steward spend cap** and entering a cap in US dollars.

## The label appeared, but no comment did

A comment headed **Claude PR Steward** normally accompanies the label. It does not appear if you muted PR Steward.

## Code Review started on a repository added for PR Steward

When other repositories are already in the **Repositories** table, adding one opens no dialog, and the new repository defaults to review at every push. Code Review is billed. Set when reviews run, or turn off Code Review for that repository.